# Six wrong assumptions about MCP tunnels on Kubernetes in Claude Enterprise

**"Helm refuses an unsigned chart."** Anthropic's release workflow signs the chart and both images (`tunnel-gateway`, which is the proxy, and `tunnel-client`), but Helm, Argo CD, and Docker don't check the signatures. Verify them yourself ahead of each install and each upgrade.

**"If a digest from the registry verifies, it's the right release."** Older signed releases verify as well. The chart version and the three `sha256:` digests should come from the MCP tunnel releases page, which also lists the new `--certificate-identity-regexp` value for cosign if the signing identity changes.

**"Images that we built for our forward proxy carry over."** They do only for the release they were built on. When you verify a different release, build those images again on it.

**"A setup token works with every deployment method."** A setup token lets the stack's setup component add a certificate authority (CA) to the tunnel. `kubectl apply` and Kustomize need the "Your own server certificate" option instead. Several clusters that share one CA need either that option or "Your own CA".

**"Any MCP server can sit behind the tunnel."** Each one must use the Streamable HTTP transport, require OAuth, and fit the limits for MCP servers.

**"Our existing tunnel follows the standard setup."** Look at its page in claude.ai first. A **Beta** badge, **Beta token**, or the absence of a **Connect tokens** section marks a research preview tunnel, and "Upgrading from research preview" is what to read first.